Readers of a librarian's annual report have to tilt their heads to read the branch names under his chart, and a number sits on top of every one of its thirty bars. The data-visualization skill in Anthropic's Data Analyst plugin has typography guidance for both problems. Axis labels should be readable, which means never rotated 90 degrees if that is avoidable; the skill says to shorten or wrap them instead. Data labels, the values printed on the chart itself, add precision, but they belong on key points and not on every single bar. The skill also recommends text annotations to call out specific points. The librarian could wrap the long branch names, keep values on a few important bars, and annotate the branch he most wants readers to notice.